**Q: We've had one Playwright test failing for a while and I want to know why, going beyond the latest run. Which TestDino tool is Claude supposed to reach for?**

That is the job of `debug_testcase`. The testdino-runs skill in the TestDino plugin (GitHub repository anthropics/claude-plugins-community) tells Claude to use `debug_testcase` when the user wants "root-cause analysis and recommendations across historical runs, not just a single-run snapshot."

Scope is what separates it from the earlier tools. `get_run_details` is meant for one specific run, while `list_testcase` and `get_testcase_details` are for deeper failure analysis. `debug_testcase` is the fifth and final step of the skill's preferred flow, reserved for when you want historical debugging context on a failing test. Asking to debug the failing testcase with history matches one of the requests the skill lists as a good fit.